**Adding an abort button to our internal tool for Claude batch jobs. Which Python SDK method sits behind it, and what statuses should the UI show?**

Wire the button to `client.messages.batches.cancel`, passing the batch ID. It cancels a Message Batch that is currently processing in Claude's Message Batches API:

```python
import anthropic

client = anthropic.Anthropic()

MESSAGE_BATCH_ID = "msgbatch_01HkcTjaV5uDC8jWR4ZsDV8d"

message_batch = client.messages.batches.cancel(MESSAGE_BATCH_ID)
print(message_batch.processing_status)
```

Your UI will see two values of `processing_status` after the click. Immediately after the call it is `canceling`, and once cancellation is finalized it becomes `ended`, the same final status that a normally completed batch reaches. Poll with `client.messages.batches.retrieve` to catch that change. The ended batch might hold partial results for requests processed before cancellation.